**Our IAM policies on Claude Platform on AWS restrict engineers to specific workspaces. I assume that applies to everything they see in the Claude Console too?**

That assumption isn't safe. On Claude Platform on AWS, a Claude Console session covers the whole organization rather than a single workspace, and some Console pages bypass IAM checks.

AWS identity and access management (IAM) controls who can call the API in a workspace: policies that name the workspace's Amazon Resource Name (ARN) grant or deny that access. Those policies don't gate the Console pages that skip IAM checks, so account for the organization-wide session when you decide which engineers get Console access.